**I administer our Claude Console setup. What should I know about how batches relate to Workspaces before the team starts using them?**

Two things: visibility and spending. Batches created with the Message Batches API are scoped to a Workspace in the Claude Console. A request can view all the batches, and their results, that were created within the Workspace it runs in, so plan your Workspaces with that visibility in mind.

On spending, the spend limit you configure for a Workspace may not stop batch usage at the exact amount. Because batches run with high throughput and concurrent processing, they might go slightly over that limit.